Per-seat spend and per-surface spend are both available to an administrator who deploys Claude for M365, the Claude add-ins for Excel, PowerPoint, Word, and Outlook, on a Team or Enterprise plan. The two breakdowns appear in the CSV usage exports that are downloaded from the admin console's usage analytics dashboard. Direct sign-in with Claude accounts is the condition. For connections through a third-party platform or an LLM gateway, spend is tracked in the cloud provider's billing console and the gateway's logging.